To rotate the secret of a Claude Tag Bundle credential, send the new one in an update, and it takes the place of the stored value. An RSA key for `oauth2_jwt_bearer` goes in `private_key`, and a Google service account key for `gcp_service_account_key` goes in `key`. A `basic` credential needs both `username` and `password`. A `bearer` credential needs `headers` listing all headers along with their values. Each of these fields sits inside `auth` in the beta Claude Tag API for Claude Enterprise organizations.